`Weather` is the main server struct of the example Rust weather server for the Model Context Protocol (MCP), written with the `rmcp` crate. It derives `Clone` and has one field, `tool_router`, of type `ToolRouter<Weather>`. The impl block that holds the tool handlers is annotated with `#[tool_router(router = tool_router)]`, and `new()` fills the field by calling `Self::tool_router()`.

```rust
#[derive(Clone)]
pub struct Weather {
    tool_router: ToolRouter<Weather>,
}

#[tool_router(router = tool_router)]
impl Weather {
    fn new() -> Self {
        Self {
            tool_router: Self::tool_router(),
        }
    }
}
```